`MFG_MARGIN_RULES` defines the shape in which the Claude for Manufacturing plugin's `onboarding` skill records a plant's margin: a `default` plus `by_customer` and `by_job_type` overrides. Claude asks in plain words what margin the plant usually quotes at and whether any customer or kind of job, such as prototypes or rush work, differs. Nobody is ever asked to write JSON. A rule that does not fit the shape, such as "depends on the job", is recorded as said and goes on the gaps list, the skill's list of what is still missing.